**I usually check the fine print before adding anything. Am I right that hooking up the TurboTax plugin to Claude means accepting terms from Intuit?**

Yes. The Intuit TurboTax listing in the Claude marketplace states that by connecting, you agree to the Intuit TurboTax Terms of Service and acknowledge Intuit's Global Privacy Statement. The wording differs between the two documents: the Terms of Service are agreed to, while the Global Privacy Statement is acknowledged, and both are tied to the act of connecting. The listing links to each document on Intuit's site. The Terms of Service are at https://www.intuit.com/legal/terms/en-us/turbotax/online-license/ and the Global Privacy Statement is at https://www.intuit.com/privacy/statement/.